An integration engineer at a logistics firm is sketching a tool that works with files people have attached to Claude conversations, and she wants to know which operations exist before she writes any code. The Claude Compliance API's chat Files resource gives her three endpoints, each addressed by the file's ID, `claude_file_id`:

```
GET    /v1/compliance/apps/chats/files/{claude_file_id}
DELETE /v1/compliance/apps/chats/files/{claude_file_id}
GET    /v1/compliance/apps/chats/files/{claude_file_id}/content
```

The first returns the file's metadata. The second deletes the file permanently. The third downloads the file's content. Metadata and deletion share one path and differ only in HTTP method, while downloading adds the `/content` suffix. Her tool therefore needs three calls: one to describe a file, one to fetch it, and one to remove it.